**The cost problem when a refusal forces a model change**

After one Claude model refuses a request, sending the conversation to a different model would mean paying to cache that conversation a second time. Claude Platform has a beta feature for exactly this situation, available on the Claude API, Amazon Bedrock, Claude Platform on AWS, Claude Models on Google Cloud and Microsoft Foundry. The beta goes on the first request so that a refusal includes the token field, and the same betas go on the retry. The feature is called fallback credit, and its header is `fallback-credit-2026-07-01`.